A volunteer who maintains a community radio station's website types `claude` on the office computer and gets two words back: `Illegal instruction`. She is about to spend the evening trying a different way of installing Claude Code, hoping that one of them works.

That plan won't help. Whether the message comes from the Claude Code installer or from running `claude`, `Illegal instruction` means the native binary uses CPU instructions that her processor doesn't support, and alternative install methods download the same native binary. There are two possible causes, and another installer resolves neither:

* **Architecture mismatch:** the installer fetched a binary for the wrong kind of processor. `uname -m` on macOS or Linux, or `$env:PROCESSOR_ARCHITECTURE` in PowerShell, shows the machine's architecture.
* **Missing instruction set:** on x64 Linux the binary requires SSE4.2, which older processors lack and virtual machines can hide.

Her time is better spent identifying which cause applies.